**Q: A few of my second graders can't read our text smoothly yet. I figured reading it aloud to them plus the comprehension scaffolds from the `k12-lesson-differentiation` skill would cover it. Does the skill agree?**

It doesn't. For K–5 lessons, where applicable, the skill's ELA teacher plan carries a warning called the foundational literacy flag. It says that if students cannot read the text aloud fluently, comprehension scaffolds will not close the gap, because the prerequisite need is decoding/fluency intervention delivered separately.

Read-aloud still has a role. In the words of the `k12-lesson-differentiation` flag, "Read-aloud is an appropriate access bridge while that support is in place, not a substitute for it."